In Anthropic's Data Analyst plugin, the statistical-analysis skill instructs Claude to report what it did with outliers. Its illustrative sentence reads: "We excluded 47 records (0.3%) with transaction amounts >$50K, which represent bulk enterprise orders analyzed separately." That one line gives the number of records excluded, their share of the data, the cutoff applied, what the records represent and the fact that they received their own analysis.